**Looking from outside and looking from inside: two AI agents compared**

Anthropic's post "Preparing your security program for AI-accelerated offense" describes two ways to turn an AI agent on an organization's own systems. They differ in vantage point and in what they find.

| | Autonomous external red-teaming | Proactive hunting |
|---|---|---|
| Agent | An AI offensive agent | The same kind of agent that can find vulnerabilities in source code |
| Position | Outside the perimeter, with no credentials and no source access | Working across the organization's own telemetry |
| Task | Behave as an attacker would: work out what is reachable, fingerprint it, and try to chain the findings into a foothold | Search the environment for signs of trouble |
| What it looks for or can catch | Forgotten hosts, exposed management interfaces, default credentials, misconfigured storage | Misconfigurations and indicators of compromise |
| Schedule | Same cadence as the refresh of the inventory of internet-facing systems | Can share the cadence of the external attack-surface scan |

The value Anthropic sees in the external agent is that it can catch problems source scanning does not see. The four items in its column are the examples the post gives.

Hunting also appears in a larger loop that the post calls the "detection flywheel." That loop has four stages: ingesting threat intelligence, generating candidate detections, hunting for matches, and tuning what fires. Anthropic says all four are now within reach of frontier models, which can run the process end-to-end, and it recommends letting models drive it.